League CEO Dan Galperin called the December release, when Opus 4.5 came out, "a massive step function in the ability to agentically create and solve problems." At the healthcare software company's conference in January, he told staff that by mid-year he expected everyone on the team to be a manager of agents. In a Q&A with Anthropic, Galperin said this happened much sooner than he predicted, around March.